"Deliverables & Success Metrics" is a WG-only section of the Model Context Protocol (MCP) charter template in SEP-2149 (created 2025-01-15, Final status). A Working Group fills in an Active Work Items table with four columns: Item, Status (Draft, Review or Approved), Target Date and Champion. It also states Success Criteria, which are measurable outcomes for the WG's success. Interest Groups do not track formal deliverables, although their charters may list current discussion topics or planned outputs such as problem statements and recommendations.